Some clients' cases go unrepresented because they don't justify the hours of manual casework that a plaintiff law firm would have to put in, and the same labor caps the firm's total caseload. Anthropic's Eve Legal case study traces this to how the firms are paid. Until a case reaches an outcome, the firm carries the cost of those hours itself, since most plaintiff firms don't work on retainer and collect only on settlement. That payment arrangement is called taking cases on contingency.